# MCP Tasks and Events working group

Tasks and Events is a Model Context Protocol (MCP) working group with two strands of work: continuing Tasks development and defining how servers push state change notifications. Four people lead it, namely Clare Liguori (GitHub `clareliguori`), Peter Alexander (`poita`), Luca Chang (`LucaButBoring`), and Caitie McCaffrey (`CaitieM20`). The group has no Discord channel listed yet.